**Q: Meerko's write-sequence: how many emails, and whose style?**

Three steps, in your own voice. The write-sequence component of the Meerko plugin for Claude is described on the Claude marketplace listing as follows: "Draft a 3-step email sequence for a table, in your voice." An email sequence is a series of outreach emails, and write-sequence produces a draft of one for a table. It uses the Meerko MCP server.

For sending, the listing says that Meerko sends email sequences from your own Gmail or Outlook, and that by default every email waits for your approval.